Claude Duet names its sources. When this research preview of Claude, which you message like a person and which works in your connected apps, gives you a number or a summary, it tells you where the information came from. The origin it points to is the specific email, file, or spreadsheet behind the figure or summary.